# Troubleshooting: a Claude-built anatomy explorer shows a blank screen

**Symptom.** You asked Claude for an interactive anatomy explorer based on the SVG illustrations in the npm package `@ebi-gene-expression-group/anatomogram`. The code works, but the screen is blank.

**Cause 1: the illustrations are invisible by default.** These SVGs style every element with `fill:none;stroke:none`, so nothing is drawn. Tell Claude to apply default fills and strokes after the SVG loads and before any other styling. Also tell it to remove the `visibility:hidden` attribute in JavaScript.

**Cause 2: optimization stripped the IDs.** The illustrations come with UBERON ontology IDs embedded, and those IDs are how the app targets individual elements. Optimization removes them unless Claude sets `cleanupIds: false`.

One message covers both fixes:

```text
The SVGs style all elements with fill:none;stroke:none by default.
After loading, apply default fills and strokes before any other styling,
and remove the visibility:hidden attribute in JavaScript.
Set cleanupIds: false when optimizing so the UBERON IDs survive.
```

**If something else breaks.** A structure may refuse to highlight, or a body-system tab may stop filtering. Paste the error message into the chat, or describe what you see. Claude can trace the logic and identify the issue, so you do not need to debug the code yourself.

**Prevention.** Any quirk you already know, whether from an earlier Claude session or from your own debugging, belongs in the opening prompt. When the two notes above are missing, Claude writes working code that produces a blank screen and then spends iterations diagnosing it.